Claude Science, Anthropic's agentic research app, is built first for computational and dry-lab biologists, but Anthropic's early-access program found that wet-lab scientists and PIs (principal investigators) adopt it close behind. Anthropic explains the pattern with a comparison: Claude Science extends the computational reach of these scientists the same way Claude Code did for non-engineers.